**Q: For a dashboard, how do I tell "the backup model saved this request" from "nobody answered it" on `claude-fable-5-2`?**

Look at `stop_reason` on the final response. With the beta server-side `fallbacks` parameter, the Claude API re-runs a declined request on the fallback model, but that model can refuse too. A final `stop_reason` of `"refusal"` means that the whole chain refused and nothing rescued the request, so your code still needs a refusal path. In Python:

```python
fallback_ran = any(
    entry.type == "fallback_message" for entry in response.usage.iterations or []
)
if response.stop_reason == "refusal":
    print("Whole fallback chain refused")
elif fallback_ran:
    print(f"Served by {response.model}")
```

Seeing that a fallback ran is not proof of success; always pair that signal with `stop_reason`.